**Q: I'm reading through Anthropic's riv2025-long-horizon-coding-agent-demo. What does the coding agent do first when it starts on an app? Does it jump to the UI?**

No, the frontend comes later. ONBOARDING.md in the archived GitHub repository anthropics/riv2025-long-horizon-coding-agent-demo describes a "CDK-first" phase flow, meaning the AWS CDK infrastructure code is written before the full application logic. In Phase 1 the autonomous agent sets up the monorepo, the shared Zod schemas and `tests.json`, the file that tracks which tests pass or fail. In Phase 2a it writes the CDK stack along with stub Lambda handlers, then commits and pushes. That push triggers the `deploy-infrastructure.yml` GitHub Actions workflow. Full Lambda handlers and the frontend belong to later phases.